`pdf-parse`, `PdfPig` and `pdf-reader` are three of the eight libraries that Anthropic's legal summarization examples use to extract the contents of a PDF and convert them to text for Claude. They serve TypeScript, C# and Ruby respectively. The remaining five are `pypdf` for Python, `github.com/ledongthuc/pdf` for Go, `org.apache.pdfbox:pdfbox` for Java, `smalot/pdfparser` for PHP and `pdf-extract` for Rust.